A senior partner reading a colleague's rebalance rationale memo reaches the wash-sale line and asks whether it covers the spouse's account at another firm. The advisor had confirmed that the account exists but never supplied its holdings.

Under the portfolio-rebalance-review skill in Anthropic's Claude for Financial Advisors plugin, that account is outside the check. The skill applies a 30-day wash-sale window both before and after a sale, but only across household accounts whose holdings and transaction history were actually gathered. Being connected is not the same as being gathered: a connected account whose feed returned no cost basis or tax-lot detail is also outside.

Where the check couldn't reach the whole household, Claude is told to name the accounts it covered and the ones it didn't, and to carry that scope into the memo's wash-sale line rather than a bare "yes".